X12 837 files from a clearinghouse are one claims format that the LOAD-CLAIMS guide of the anthropics/healthcare fraud-detection skill covers. Claude asks for one recent 837P or 837I file and inspects it:

```
head -c 50k file.x12
```

It looks at the ISA/GS/ST envelope and at three loops: 2300 (claim), 2400 (line) and HI (diagnosis). The converter, `ingest.js`, walks those loops and sends 2300 to `claims`, 2400 SV1/SV2 to `claim_lines`, and HI to `claim_dx`.